"Make a deck about our spending" is what Tomás, a department head, typed into Claude. The slides that came back were generic, and he spent an hour reshaping them for the people who would actually read them.

Claude builds a better first version of an artifact, such as a Claude Slides deck, when it has more context about the work. Two additions help Tomás. First, he names the audience and the purpose: "This is for my leadership team, who will use it to set next quarter's budget." Second, he shows an example by attaching a deck, doc or screenshot that he likes and saying what to take from it: "Match the structure of this deck, not its colors." The instruction tells Claude which parts of the example matter and which to leave behind.